**I've built against the User Profiles API for a while. If a program says `active`, that means the same thing whichever program it is, doesn't it?**

Not necessarily. `BetaUserProfileProgramStatus`, a user profile's status in a program in the Claude API's beta User Profiles API, has three values: `active`, `pending` and `rejected`. What they mean is set by each program's own `status` field. In Enterprise Frontier Safeguards, for example, `pending` means Anthropic's decision on the entity is awaited, `active` means Anthropic has approved the entity for the program, and `rejected` means Anthropic declined it or removed it from the program. There, `active` does not mean any one feature is approved; that is read from `features`.